**Q: Code Review works on any Claude plan and any Git host, correct?**

That's mistaken. As Anthropic's December 17, 2026 article "The path to an AI-native SDLC" explains, Code Review is part of Claude Ship, and Claude Ship needs GitHub repositories and a Claude Team or Enterprise plan. Three configurations also rule it out: Claude Ship isn't available with Zero Data Retention, with the HIPAA configuration, or with customer-managed encryption keys. The authors give these requirements as an example of why an organization should review how different features work with its stack while it prepares for an AI-native software development lifecycle.